**Briefing: SIP Phone, TSP and Usage Endpoints in the Zoom Meetings API**

This briefing covers two tags and one group of reports from the Meetings API inventory in the Zoom plugin for Claude, kept in `anthropics/knowledge-work-plugins`. A tag is a named group of operations, and each operation has an operation ID.

**SIP Phone (four operations).** The collection path is `/sip_phones/phones`. A `GET` there lists SIP phones (`ListSIPPhonePhones`), and a `POST` enables a SIP phone (`EnableSIPPhonePhones`). A single phone is addressed at `/sip_phones/phones/{phoneId}`, where `PATCH` updates it (`UpdateSIPPhonePhones`) and `DELETE` deletes it (`deleteSIPPhonePhones`).

**TSP (eight operations).** These work at two levels.

- *Account:* `GET /tsp` reads the account's TSP information (`tsp`), and `PATCH /tsp` updates it (`tspUpdate`).
- *User setting:* `PATCH /users/{userId}/tsp/settings` sets the global dial-in URL for a TSP user (`tspUrlUpdate`).
- *User's accounts:* `GET /users/{userId}/tsp` lists them (`userTSPs`), and `POST` on the same path adds one (`userTSPCreate`).
- *One TSP account:* `/users/{userId}/tsp/{tspId}` accepts `GET` (`userTSP`), `PATCH` (`userTSPUpdate`) and `DELETE` (`userTSPDelete`).

**Usage and billing reports.** Telephone reports are in neither tag. They are at `GET /report/telephone` (`reportTelephone`) in the Reports tag. Its neighbors for usage are `GET /report/daily` (`reportDaily`) and `GET /report/cloud_recording` (`reportCloudRecording`), which cover daily usage and cloud recording usage. Billing reports come from `GET /report/billing` (`getBillingReport`), and billing invoice reports from `GET /report/billing/invoices` (`getBillingInvoicesReports`).

All paths are relative to `https://api.zoom.us/v2`.